A quality manager is answering setup questions while the accountant is away, and he does not know the shop's hourly labor figure. A quote still has to be priced. The Claude for Manufacturing plugin stores a rate the person answering did not know as a placeholder, in the rates file, together with its assumption:

```markdown
- **Labor rate:** placeholder 62.00/hr - assumed from the FY25 budget, not confirmed
```

The `quote-build` skill prices on it and labels every line it touches "placeholder rate — not confirmed". The gaps list names the placeholder but never its value. The plugin's config profile does not class a placeholder as a sensitive value, because it is not the plant's real number. When the accountant's real value is supplied, the rate becomes confirmed and the placeholder marker drops.